**Can my resume loop count on always holding a working token?**

No. In Resumable Messages (beta, header `resumption-2026-10-08`) on Claude Platform, the resumption token that continues an unfinished turn has limits on its lifetime and its size, and some stops return no token at all. An expired token produces a 400 `invalid_request_error` with the code `resumption_token_unusable`.

Give your loop a branch for an unfinished turn with no usable token. You have three choices:

- **Retry** an earlier resuming request with its token and blocks, discarding later responses. This works only until that token expires, and server tools can run again.
- **Start again** with no token and without the turn's blocks.
- **Ask Claude to continue** with a `user` message after the complete blocks, once you've prepared the turn.

If the context window is full, shorten the conversation and start again.